How can a client tell whether open scripts will survive an error that came as their thread started to run again? In Claude Managed Agents (beta) with async tools, for an `exhausted` error (`session.error` with `retry_status` type `exhausted`) from outside a model request, two outcomes exist. Either the scripts remain open because a call still waits on you, or the server ends every one of them at the thread's next run. The reason on the idle event distinguishes them: `requires_action` marks the first outcome and `retries_exhausted` marks the second.